**Q: As far as I can tell, the two bash code execution output types in the Claude Messages API, the plain one and the "Param" one, have the same fields. Have I got that right?**

Yes, they match. `BashCodeExecutionOutputBlock` and its request counterpart `BashCodeExecutionOutputBlockParam` each have two fields: a `type` set to `"bash_code_execution_output"` and a `file_id`, which is a string. In outline, both look like this:

```
type: "bash_code_execution_output"
file_id: string
```

One small difference appears in the Claude Messages API reference. `BashCodeExecutionOutputBlock` lists `bash_code_execution_output` as the default for `type`, whereas `BashCodeExecutionOutputBlockParam` lists no default for it.